**Q: If an admin withdraws their sign-off on a Claude Security posture control, does that generate an event I can alert on?**

Yes. That sign-off is called an attestation, a person's recorded statement of how the organization stands on a control. The Compliance API Activity Feed writes an activity, also called an event, whenever someone clears an attestation, changes one, or attests in the first place.

Automatic endings are less dependable. When an attestation ends without a person acting, the feed records an activity only sometimes, so a quiet feed doesn't prove that the attestation is still in effect.

Your Compliance Access Key needs `read:compliance_activities` or `read:org_audit` to read these activities.